A platform engineer wants his team's Claude Code cloud sessions to install dependencies from the company's own mirror rather than relying on public registries. He has listed the mirror's host in the environment, but sessions can still reach the public ones.

The **Allow package managers** checkbox controls this. At **Limited** network access, while the box is checked, sessions reach the default allowlist (package registries, GitHub, and cloud SDKs) as well as the hosts in **Allowed domains**. Clearing it excludes the default allowlist. Existing sessions might still reach some registries, such as npm and PyPI, after access is removed.

Because the team uses a shared environment, which an Owner edits, one warning applies: clearing the checkbox can also drop MCP connectors, and checking it again may not bring them back. To keep a connector, an Owner adds its server URL's host to **Allowed domains**, and sessions that start afterward get it.